**Q: Our ops lead asked me to put our cost code on my Claude project. I'm not an owner or anything. Can I even do that?**

Yes, provided you have "Can edit" access to the project and an Owner has already created the tag, such as `cost_code`. Project tags are in beta on Claude Enterprise plans. To add one:

1. Open the project.
2. Under Tags, click "Add tag."
3. Select the tag, then pick or enter a value, such as `CC-1042`.

On the new version of projects (beta), only the project's creator can tag it. Be careful with anything you type: tag names and values are visible to all users in your organization, so they shouldn't contain sensitive information.